**File paths in `claude_desktop_config.json`**

`claude_desktop_config.json` is the file that tells Claude Desktop which local Model Context Protocol (MCP) servers to run. The file paths that it contains must be valid, and they must be absolute, not relative. Paths are one of the things to check when a server does not show up in Claude Desktop. This macOS entry for the Filesystem Server uses absolute paths, with `username` replaced by your computer username:

```json
{
  "mcpServers": {
    "filesystem": {
      "command": "npx",
      "args": [
        "-y",
        "@modelcontextprotocol/server-filesystem@2.4.1",
        "/Users/username/Desktop",
        "/Users/username/Downloads"
      ]
    }
  }
}
```